Volunteers who maintain a citizen-science bird-survey site prefer open-source tooling. Their species-lookup agent calls the Claude API, and so far they debug it by scattering print statements through the code.

Among the partner destinations for Claude's OpenTelemetry traces, two are described in open-source terms. Langfuse is an open-source platform for agent observability and evaluation. Elastic offers observability built on open source. Either can receive traces, which record a request as a series of spans, one per step such as a model request or tool use.

Because the agent's own tools run through the SDK's tool runner, the volunteers need SDK tracing to see them: install the Anthropic SDK and register a tracer provider, with no permission required. API tracing, where an Admin adds a destination in the Claude Console or Admin API, does not capture those client tools.